`allowRead` and `allowWrite` hold the paths that Claude Code's sandbox opens for reading and writing. Claude Code 2.1.349 changed how they treat a path that ends in a space on macOS, Linux and WSL: the entry now opens only that exact name. Anthropic's advice in the changelog is to remove stray spaces from these paths.